`request_options: {middleware: send_x_api_key}` attaches a middleware to a single request in the Claude API Ruby SDK for API version `2026-10-21`. `Anthropic::AWSClient` needs this form because its constructor does not accept `middleware:`. The client now sends its key as `Authorization: Bearer <key>`, and the middleware below moves the key to `x-api-key` for a proxy or gateway that reads that header. Pass the option on every request that goes through such a proxy.

```ruby
send_x_api_key = lambda do |req, nxt|
  next nxt.call(req) unless req.headers["authorization"] == "Bearer #{api_key}"
  nxt.call(req.with(headers: {**req.headers.except("authorization"), "x-api-key" => api_key}))
end

# With each Anthropic::AWSClient request:
# request_options: {middleware: send_x_api_key}
```